A people-operations analyst at a logistics company is handed a spreadsheet of staff survey answers and notices that a few rows have no email address. He wonders whether the download was damaged.

The file is the CSV that an organization admin downloads for an in-app survey in Claude, and blank addresses are expected. The export has one row per response. A row holds the member's email address, the groups, department and cost center through which they were invited, the product they answered in, the submission time, and their answers. The email cell stays blank when the address is no longer available, for example because the person has left the organization.

To trace where the file came from, the company can query the Compliance API at `GET /v1/compliance/activities` for the `claude_survey_responses_exported` activity, which is recorded for such a download and gives the `survey_id` and `response_count`.